**The WIF token exchange: successful and failed results**

The token exchange in Workload Identity Federation (WIF) trades a Kubernetes pod's projected service account token, a JWT signed by the cluster, for an Anthropic access token used with the Claude API. Its result shows whether a self-managed cluster is configured correctly. On success it returns `access_token`, a string that starts with `sk-ant-oat01-`, and `expires_in`, a number of seconds. A failed exchange can return status `401` with the error type `authentication_error` and the message `Authentication failed`. That error response is opaque and gives no cause.